**Troubleshooting: common snags when adapting Claude for commerce**

Claude for commerce is the open-source blueprint for a shopping agent and a merchant agent on Claude. The entries below cover situations that come up when fitting it to your own systems, either by hand or with its Claude Code plugin.

**The agent has tools for a system my business lacks.**
Switch that system off with the blueprint's configuration flags. Doing so removes both its tools and the prompt lines that go with it.

**The backend interface is too large for our pilot.**
The backend interface is the layer you implement over your services so the agent can reach them. A pilot does not need all of it. Build search and product details, and leave stubs for the remainder.

**We already run a commerce agent and do not want a fresh scaffold.**
Use `/review-commerce-agent` from the Claude Code plugin. It builds a map of your current agent, compares that with the reference, and converts the parts you choose.

**Our agent works but is missing one flow.**
Run `/add-commerce-flow`. For that one flow, it brings over the skill, connects the tools the skill's flow calls, and drafts the first eval cases.

**Nothing in CI tests the agent.**
Run `/author-commerce-evals`. It delivers a replay gate for CI, together with a runner and starter cases based on your own catalog.

**The assistant still lacks our identity.**
When adapting by hand, set your brand name, assistant name, and voice. That step sits alongside implementing the shopping or merchant backend interface and configuring the flags.